**How the beta Models API answers yes or no about a capability**

Whether a Claude model supports a given capability is a yes-or-no question, and the beta Models API on the Claude platform answers it with one boolean named `supported`. The object that wraps this lone boolean is called `BetaCapabilitySupport`, and a value of `{"supported": false}` means the model lacks that capability. For a model's capability information as a whole, the API defines a separate type, `BetaModelCapabilities`.